The "ami" suite is Cox Communications' family of Claude-based marketing and sales agents. It includes CAMI for marketing and SAMI for sales, and it also supports order-fulfillment specialists. Anthropic's June 29, 2026 case study states that all of the suite works from one shared knowledge base and connects to Cox's tools through the Model Context Protocol (MCP).